Downloading skills, running tool calls, and posting results back are the jobs to be done for each work item that a self-hosted Claude Managed Agents worker (beta) claims. When a webhook triggers the worker, the handler's own part is to drain the queue after `session.status_run_started` fires and to hand off each item it claims. One SDK method performs those three jobs and returns. Python calls it `handle_item()`, TypeScript calls it `handleItem()`, and Go calls it `HandleItem()`.